# Design note: shaping what users see in a managed Claude Desktop deployment

**Goal.** Decide which managed configuration keys control the visible surface of Claude Desktop, using settings from v1.21459.0 (2026-07-14) and v1.24012.0 (2026-07-21). Each setting has an MDM name for plist or registry deployment, and several have a separate JSON path for local-file or bootstrap configuration.

**Chat.** `chatTabEnabled` allows the Chat tab and `chatAdvancedFileAnalysisEnabled` allows advanced file analysis. Both left Beta in v1.21459.0 and became generally available. That release changed neither availability nor defaults, and both stayed opt-in, so we set them ourselves.

**Announcements and tool search.** v1.21459.0 added two booleans: `disableFeatureDiscovery` hides feature announcements, and `toolSearchEnabled` turns on tool search.

```json
{
  "featureDiscovery": { "disabled": true },
  "workspace": { "toolSearchEnabled": true }
}
```

**Model picker.** The boolean subfield `inferenceModels[].prefer1m`, also from v1.21459.0, makes a model's 1M-context variant the default picker selection. The condition is that the model is the default entry, so we set it on that entry.

**Names and previews.** v1.24012.0 added the MDM keys `userContentRendererUrl`, a string holding the origin of the artifact preview iframe, and `enduserAttribution`, a boolean for end-user attribution. That release's JSON kept them at the top level with two display strings:

```json
{
  "deploymentDisplayName": "<string>",
  "deploymentDisplaySubtitle": "<string>",
  "enduserAttribution": "<boolean>",
  "userContentRendererUrl": "<string>"
}
```

**Later changes to allow for.** v1.25927.0 (2026-08-04) corrected the spelling to `endUserAttribution`, with the earlier spelling still accepted but recording a configuration warning. It also let the two display keys come from MDM or a local file as well as a bootstrap server.